**First Claude Code routine: is it really one command?**

Yes, according to the description of the Code with Claude session on building a proactive agent workflow with Claude Code. The command it names is `/schedule`, and it says attendees will "leave one /schedule command away from your first." Routines are what the description credits with turning Claude Code into a proactive teammate, one that reads the developer's repository and opens a pull request before the developer has opened their laptop. The same description says that attendees will see a routine built end to end and will learn the three decisions behind any routine, which are the trigger, the context and the steering.